**Writing up Claude Managed Agents for my team's design notes. What should I record about its release status, where it runs, and what happens to session data?**

Record it as a beta feature with the beta header `managed-agents-2026-04-01`. It is offered in beta on three platforms: the Claude API, Claude Platform on AWS, and Claude Models on Google Cloud (Anthropic managed).

On data, note two things. Managed Agents is not eligible for zero data retention (ZDR), with one exception: self-hosted Managed Agents under Legacy ZDR. Sessions are also stateful resources, so a session's transcript persists until you delete it.